# Choosing a side for service account workspace membership (Anthropic Python SDK)

A service account's membership in a workspace can be reached from two resources in the Anthropic Python SDK, and both represent it with the `ServiceAccountWorkspaceMember` type. The choice depends on which ID you start from and which operation you need.

**You have a service account and want its workspaces.** Use `client.organization.service_accounts.workspaces`. Its `list(service_account_id, **params)` sends GET /v1/organizations/service_accounts/{service_account_id}/workspaces and returns `SyncPageCursor[ServiceAccountWorkspaceMember]`. Its `add(service_account_id, **params)` sends POST to that path and returns one `ServiceAccountWorkspaceMember`.

**You have a workspace and want its service accounts.** Use `client.organization.workspaces.service_accounts`. Here `list(workspace_id, **params)` and `add(workspace_id, **params)` send GET and POST to /v1/organizations/workspaces/{workspace_id}/service_accounts, with the same return types as on the other side.

**You need to read or change one membership.** Only the workspace side can do it. `retrieve(service_account_id, *, workspace_id)` (GET) and `update(service_account_id, *, workspace_id, **params)` (POST) act on /v1/organizations/workspaces/{workspace_id}/service_accounts/{service_account_id} and return a `ServiceAccountWorkspaceMember`. The service account side offers `list`, `add` and `remove` and nothing more.

**You want to remove a membership.** Both sides have `remove`, with mirrored arguments and different response types:

| Resource | Signature | Returns | DELETE path |
|---|---|---|---|
| `client.organization.service_accounts.workspaces` | `remove(workspace_id, *, service_account_id)` | `WorkspaceRemoveResponse` | /v1/organizations/service_accounts/{service_account_id}/workspaces/{workspace_id} |
| `client.organization.workspaces.service_accounts` | `remove(service_account_id, *, workspace_id)` | `ServiceAccountRemoveResponse` | /v1/organizations/workspaces/{workspace_id}/service_accounts/{service_account_id} |

In each signature, the argument after `*` is keyword-only, so it has to be passed by name.